**Telling the key's ID from the workspace's ID**

A script that sets up a customer-managed encryption key (CMEK) on Claude Platform handles one ID for the registered key and another for the target workspace. The key's ID is the `id` of the `"type": "external_key"` object returned at creation. This Python SDK code, with `client = anthropic.Anthropic()`, shows where each belongs:

```python
client.organization.external_keys.validate("ekey_<id>")

client.organization.workspaces.update(
    "<workspace-id>", external_key_id="ekey_<id>"
)
```

The second Admin API call attaches the key irreversibly. The prefix tells the two IDs apart: the value for `<workspace-id>` starts with `wrkspc_`, while the key's ID has the form `ekey_<id>`.